**Settings that return to defaults during Claude's HIPAA transition**

Some organization-wide configurations in Claude go back to their defaults when an Enterprise organization moves to a HIPAA-ready state. The details of which ones change appear in two places: the Implementation Guide and the onboarding modal. Organization settings provide no way to undo the move, so reviewing the Implementation Guide and the Business Associate Agreement (BAA) is required before acceptance. The action behind both the reset and the irreversible transition is enabling HIPAA.